Why would an agent definition switch off web search and web fetch? In the quickstart for the beta Anthropic Terraform provider, the `anthropic_beta_agent` resource contains these entries under `agent_toolset_20260401`, the built-in toolset:

```hcl
configs = [
  { web_search = { enabled = false } },
  { web_fetch = { enabled = false } },
]
```

Left on, the tools would come back empty. The cause is the Claude Managed Agents environment: it uses limited networking and sets no `allowed_hosts`, and that restriction applies to both web tools.